In-memory, per-call searching is how Anthropic handles the tool definitions that a Claude API request submits for discovery, and none of it is stored after the response. The feature in question is the tool search tool, a server-side tool that finds and loads definitions on demand for Claude 4.5 and later models. It is eligible for zero data retention (ZDR), although Covered Models are subject to restrictions.